Starting a new conversation isn't necessary to get a different model in Claude. In a chat that is already under way, a user can pick another model whenever they like, and the first reply affected is the next one Claude gives. The control for this is the model selector, opened from the model name beside the send button.